The last 10,000 agent runs are the pool that Curative samples every few days when it looks for problems in its agent system. CEO Fred Turner reuses one unchanging prompt for this, which asks for a sample of those runs, a flag on anything weird, and a pull request (PR) containing a fix. He said the improvement loops come from going over lots of historic conversations and asking how they could have gone better. The health insurer calls this improving the system from outside the run, and the tool doing the review is Claude Code.